A bioinformatician at a small biotech company has unlabeled cells and wants them named from an annotated atlas. Before starting, she needs to know whether she must build a model herself or can reuse someone else's.

Either route works. The file `label_transfer.md` in the scvi-tools skill, part of the bio-research plugin in Anthropic's knowledge-work-plugins repository, lists three workflow options for label transfer with scANVI, the scvi-tools model it uses to carry cell type annotations from a reference atlas to new query data.

1. She can train a new scANVI model on the reference and then map the query.
2. She can load an existing pre-trained model, for example from Model Hub.
3. She can use scArches, which extends an existing model with query data and preserves the reference.

The second and third options both start from a model that already exists.